`inferenceCredentialHelper` is the managed-configuration key for the credential helper script in Claude Desktop on 3P (third-party), and the app labels it "Helper script". Two companion keys go with it: `inferenceCredentialHelperWindows`, labeled "Helper script (Windows)", and `inferenceCredentialHelperArgs`, labeled "Helper script arguments". The three keys belong to the Connection category, and all of them carry the badge showing that they also work with the Admin Console.